**Q: We deleted a skill through the public API, and its versions went with it. I expected the Compliance API to show a deletion entry for each version, but there's just one record. Did something go wrong?**

No, that is the designed behavior. When a deletion removes a skill's versions in the same request (the public API's cascading skill delete), the `GET /v1/compliance/activities` feed gives one consolidated record rather than one version-deleted activity per version. That record is the `claude_skill_deleted` activity, with `versions_deleted` set to the number of versions removed. You can reconcile it against the earlier version-created records. Its `deleted_version_ids` array lists the removed IDs, up to the newest 1000. `versions_deleted` is optional and nullable, since it is set only for this kind of delete.